A platform engineer at a logistics company notices that her team's assistant rediscovers the same kind of failure every few weeks, and she wonders when a recurring note should become a permanent procedure. Anthropic's Claude on-call setup for CI/CD failures, described by Sachin Malhotra in an August 18, 2026 article, handles this with two layers. The first is lessons.md, a markdown log of every resolved incident that records what happened, the root cause, the fix and the gotcha worth remembering. Claude appends to it automatically and reads it at the start of each new investigation. The second is the investigation skill, the standing instructions that guide the agents doing triage. When the same pattern shows up enough times in lessons.md, the team promotes it into the investigation skill itself.